A mistyped profile name in the environment goes unnoticed while a C# v13 client for the Claude API is being constructed. The Anthropic C# SDK v13 resolves an environment credential only at first use, so the exception arrives with the first request. The variable involved is `ANTHROPIC_PROFILE`, and the `AnthropicClient` constructor no longer throws when the profile it names doesn't exist.